**What `"ai_support_only"` and `"human_support_restricted"` belong to**

The strings `"ai_support_only"`, `"human_support_restricted"` and `"unspecified"` are the possible values of an organization's support contact routing mode in the Compliance API activity feed (`GET /v1/compliance/activities`). One of them, or null, fills `previous_value` for the mode before a change and `current_value` for the mode after it. A `claude_organization_settings_updated` activity reports such a change in its `updates` array under the type `support_contact_mode`.